Uploading a fax file to Zoom Phone has no dedicated upload scope in the granular OAuth table kept by the Zoom plugin for Claude in anthropics/knowledge-work-plugins. The upload endpoint is listed with exactly the scopes that sending a fax uses. An app calling either "Upload fax file" or "Send fax" therefore requests `phone:write:send_fax:admin`, `phone:write:send_fax:master` or the unsuffixed `phone:write:send_fax`.